**I just added the PaperOffice plugin to Claude and I'm staring at an empty chat. What sort of thing would I even ask?**

PaperOffice suggests five requests in its Claude marketplace listing:

- "Which supplier invoices are due this month?"
- "Find our lease agreement and tell me the last day for notice."
- "Check this delivery note against the order."
- "Start our approval workflow for the new invoices."
- "Redact the personal data in these HR files before I share them."

The first three ask Claude to find, read or compare documents in your PaperOffice account. The last two ask it to act, by launching a workflow and by redacting files.